`ReviewRemovalDeletesVersions` is the statement that grants permanent deletion, `s3:DeleteObjectVersion`, to the review role of a customer-held Amazon S3 bucket under Enterprise Frontier Safeguards (EFS) on Claude Platform. It covers `review-cases/*`, `review-summaries/*` and `review-notices/*`, and it applies only when the session's source identity, the label for its job, is `anthropic-efs-review-removal`. That identity has one other S3 action: `ReviewRemovalListsVersions` allows `s3:ListBucketVersions` on the same three prefixes.

```yaml
Condition:
  StringEquals:
    aws:SourceIdentity: anthropic-efs-review-removal
```